Jack Naglieri, founder of the cloud security monitoring company Panther, described the problem facing security teams in Anthropic's case study: "While detection engineering helped tame the noise, we still have a fundamental challenge: analyzing massive volumes of security signals at human speed." He then drew a contrast between two approaches. Traditional automation, he said, follows predetermined paths, whereas AI agents can adapt, learn and make informed decisions using the broader context and history of an environment.